**Worked example: a Python manual loop for an eagerly streamed Claude tool**

An agent built on the Claude Python SDK has a `write_file` tool with `eager_input_streaming: true`, which makes the API send the input unbuffered. The first task is reading the response safely. Input that cannot be parsed at all raises `ValueError` from the stream iterator, so the `try` encloses the full `with` block. Here `request` is the application's dictionary of request arguments.

```python
for attempt in range(3):
    try:
        with client.messages.stream(**request) as stream:
            message = stream.get_final_message()
        break
    except ValueError:
        if attempt == 2:
            raise
```

Next comes `stop_reason`. Anything other than `tool_use` means no tool executes. The agent raises the limit and retries on `max_tokens`, trims the conversation on `model_context_window_exceeded`, continues the turn on `pause_turn`, and halts on `refusal` or `schema_enforcement_failed`.

When the stop reason is `tool_use`, the input still needs validation, and a manual loop has no helper to do it. A pydantic model would serve; explicit type checks work as well:

```python
import json

def is_valid(data):
    return (isinstance(data, dict)
            and isinstance(data.get("path"), str)
            and isinstance(data.get("contents"), str))

def invalid_result(tool_use_id, raw_text):
    return {
        "type": "tool_result",
        "tool_use_id": tool_use_id,
        "is_error": True,
        "content": json.dumps({"INVALID_JSON": raw_text}),
    }
```

A failed check is treated the same as invalid JSON. Since `get_final_message()` returned the block, the agent writes no file and sends `invalid_result` with the raw text it received, giving Claude a chance to try again. `json.dumps` takes care of escaping quotes in that text.

The TypeScript counterpart of the check is `schema.safeParse(block.input)`. A raw SSE or cURL client strictly parses the joined fragments with `JSON.parse` first and validates afterward.